**Three ways to bring an eval's price down**

A rejected estimate for a Claude app's eval leaves three options. The grading model can be swapped for a less expensive one, caching can be made more aggressive, or the case list can shrink. Shrinking works because an input with the same pass or fail result every time adds no information between rounds. The trial run shows which inputs vary in score across repetitions, sit far from the median, or draw disagreement from the judge. Keeping the K highest on those measures is called trimming to the discriminating cases.